**The `claude` command on first launch**

The `claude` command, run in a terminal after Claude Code is installed, opens a browser window for login the first time it launches.

```bash
claude
```

Once the login completes, the terminal displays `Login successful` and asks the user to press `Enter` to continue. Some cases can skip this login prompt, such as an approved `ANTHROPIC_API_KEY` environment variable or an earlier sign-in.